# Code review: an export handler that misreports timeouts

This TypeScript comes from an MCP App, an interactive UI that renders in Claude. It uses `app.downloadFile` (`@modelcontextprotocol/ext-apps` 1.1.2 or later) to save a CSV file, which `contents` holds.

```ts
try {
  const { isError } = await app.downloadFile({ contents });
  message = isError ? "The download didn't finish." : "Download started.";
} catch {
  message = "Nothing was saved.";
}
```

**Comment 1: the structure is right.** Handling both `isError` and a rejection is necessary. Cases such as a refusal or a user's cancel come back as `isError: true`, and failures outside those cases reject the promise. Keep the error object, though, because its message and `code` reveal the cause.

**Comment 2: the default wait can run out.** With no second argument, the MCP Apps SDK stops waiting after 60 seconds and rejects with a message that includes `Request timed out`. Claude sets no time limit on the **Download file** dialog, so a user can take longer than the SDK waits. Pass `timeout`, in milliseconds, in the second argument.

**Comment 3: "Nothing was saved." can be false.** After a timeout, the dialog can stay open, and its **Download** button still works. The user might click it and get the file. Say only that the outcome is unconfirmed.

Revised version:

```ts
try {
  const { isError } = await app.downloadFile({ contents }, { timeout: 600_000 });
  message = isError ? "The download didn't finish." : "Download started.";
} catch (error) {
  console.error(error);
  message = "The download couldn't be confirmed.";
}
```

The value `600_000` gives the user ten minutes. A timeout remains possible after that, so the cautious wording stays.